Helping developers write and understand code faster was the design goal of an AI coding assistant that came out in 2023 under the name Cody. The company behind Cody is Sourcegraph, which works in code intelligence and makes developer tools for searching and navigating code throughout a whole codebase.